Setting up a new MacBook to work on a board-game rules explainer, a contractor runs the project's install step under Homebrew Python, and `pip` refuses to proceed. The project calls Claude through the client's AWS account.

The package being installed provides `AnthropicAWS`, the Python client for Claude Platform on AWS. It is in beta, and it handles AWS Signature Version 4 (SigV4) signing, builds the base URL from the region, and sends the `anthropic-workspace-id` header, so the explainer's code does none of that by hand.

The refusal is a PEP 668 `externally-managed-environment` error, which can occur on macOS with Homebrew Python or in other externally managed Python environments. Creating and activating a virtual environment first avoids it:

```bash
python3 -m venv .venv && source .venv/bin/activate
pip install -U "anthropic[aws]"
```